**Q: I saw something called Nansen in the Claude marketplace. What is it?**

Nansen is a plugin listed in the Claude marketplace at claude.com/marketplace/plugins/nansen. It supplies crypto and blockchain analytics for three kinds of subject: tokens, wallets, and Smart Money, which is one of the categories of market participant whose activity Nansen tracks. The listing's summary line names Ethereum, Solana, Base and Hyperliquid as covered chains and adds "and more." In the listing's words, "Nansen brings crypto and blockchain intelligence into Claude." The marketplace page has an "Add to Claude" button, and the plugin requires signing in with a Nansen account.